**Which proxy handles sign-in, Web Fetch and the sandbox download**

Signing in inside Claude Desktop on 3P, running the connection test, loading the model list and using the app window all go out the same way. So do Web Fetch in the Claude tab and remote managed MCP servers, because the app itself makes those connections. The sandbox download from `downloads.claude.ai` and any enabled telemetry or crash reports to Anthropic join them. All of this follows the app proxy: the pinned `egressProxyUrl` or `egressProxyPacUrl` when present, or else the operating system's proxy settings.